**Q: I was about to write my own JSON differ to see whether our agent rewrites history between Claude API calls. Does something already exist?**

Yes, the preserved-thinking migration workflow includes a Python script. Pass it a capture of one conversation, a `.jsonl` file with one request body per line in send order:

```text
python3 shared/preserved-thinking-migration/prefix_diff.py captures/conversation-0001.jsonl
```

It compares each request with the next and ignores what the API ignores, such as `cache_control` markers, key order and tool order, all of which a generic differ may flag. This matters on models with preserved thinking, such as Claude Haiku 5.5, where editing an earlier turn invalidates later thinking blocks. The output quotes changed conversation content, so it is not safe to share.